`audio_only`, `chat_file`, `timeline` and `audio_transcript` are Zoom recording file types listed alongside the view types in the REST API recordings reference of the Zoom plugin in Anthropic's knowledge-work-plugins repository. `audio_only` is an audio file in M4A format. `chat_file` is the chat transcript, `timeline` is the meeting timeline, and `audio_transcript` is a transcript in VTT format.